`allowedProviders` is a managed setting for Claude Code v2.1.285 or later that lists the services a machine may reach Claude through, such as the Anthropic API, Amazon Bedrock, or an LLM gateway.

```json
{
  "allowedProviders": ["anthropic", "bedrock"]
}
```

It is unset by default, and then any provider can be used. With a list in place, a session on an unlisted provider is refused at startup, at login, and when it next contacts the API. Switching to an unlisted provider mid-session is therefore refused too. The refusal message names what selected the provider and the steps to continue.